# Administrator's briefing: Claude Code cloud sessions and Code Review, October 23–26, 2026

## Access by role
Version 2.1.310 (October 23, 2026) added two permissions to Enterprise custom roles: one for Claude Code cloud sessions and one for Remote Control. Owners gained the ability to control access to each feature separately by role. Admin settings changed to match. Turning on Cloud sessions or Remote Control began asking for confirmation and listing the custom roles that hold the permission, so an Owner sees which roles are affected before confirming.

## Setup scripts
A cloud environment can have a setup script. The same release added a Choose file button that loads this script from a file. The checklist shown when a cloud session starts also began displaying the script's output in a scrolling box, which is the place to look when checking what the script printed.

## Bringing a session to a local machine
`/teleport` and `claude --teleport` load a cloud session locally. A long session may have been compacted, meaning earlier messages were replaced by a summary. Version 2.1.311 (October 26, 2026) added a warning for the case where such a session loads from its last compaction. Team members who see it should know that the messages the compaction summarized are not in the local copy.

## Code Review retries
Version 2.1.311 also made Code Review more reliable. A review whose session fails to start because of a transient server fault began getting one automatic retry, and the check run reports that. If the model still can't analyze the change on the automatic retry, the check run states that no further automatic review will start.